To predict which failed Claude calls get another attempt, an engineer on a parking-permit chatbot taped a list of HTTP status codes to the monitor. A colleague points out that the list cannot be the whole story and asks what outranks it.

A response header does. When a response carries `x-should-retry`, whose value is `true` or `false`, the Anthropic Python SDK obeys that header in place of the status code. A 5xx server error is normally retried, but with `x-should-retry: false` the SDK leaves it alone. With `x-should-retry: true`, the header calls for a retry even if the status is absent from the list.

Without the header, the status decides, and the retried statuses are 408, 409, 429 and 5xx. On an `APIStatusError`, the exception for API error responses, `response` holds the raw `httpx2.Response` with its headers, where the engineer can check.